Three questions narrow down the right multiagent setup in the Claude Managed Agents beta. Will the agent need to reply to a helper after its report, or rely on listed specialists that carry their own system prompts and tools? Then delegate to subagents. Should a single agent do everything, with a model's judgment at planning time or at a final review? Then give the session an advisor (unavailable on Amazon Bedrock). Does the job simply need more than one agent? Most such work goes to dynamic workflows, which are agent-written programs that run many agents in the background.